**Glossary: cost and observability terms for Claude in Microsoft Foundry**

**Azure Marketplace.** The channel through which Claude in Microsoft Foundry is billed. The charges land on the customer's Azure bill.

**Claude Consumption Unit (CCU).** The unit in which Claude usage on Foundry is denominated. A CCU measures consumption and is not a prepaid credit. Customers hold no CCU balance and make no CCU commitment.

**Metering.** The recording of CCU usage, which Foundry does on an hourly basis.

**Invoiced in arrears.** Billed after the usage has happened. For Claude on Foundry the invoice comes monthly.

**Cost Management.** The Azure tool for watching what Claude usage costs and for forecasting that cost.

**Azure Monitor.** The Azure service that tracks how much the API is used, how long calls take (latency), and how often they fail (error rates).

**Azure Log Analytics.** The place to run queries against request/response logs and analyze the results.

**Rolling 30-day log.** Anthropic's recommended minimum for activity logging on Foundry. Keeping 30 days or more of history, with the window moving forward each day, lets a team understand its usage patterns and look into potential issues.

**Logging ownership.** Azure's logging services are set up within the customer's own Azure subscription. Switching them on does not give Microsoft or Anthropic any access to content past what is necessary for billing and for operating the service.